**Q: Our groups mostly come from SCIM provisioning. Do those show up in the Compliance API like groups an admin makes by hand? And I assume it logs only changes, never someone just looking?**

A: On the first point, yes: `group_created` and `group_deleted` are recorded whether an RBAC admin or SCIM provisioning created or deleted the group. When one or more members are added to a group, the feed records `group_member_added`, so a single event can cover several people. Your second assumption is wrong, because `GET /v1/compliance/activities` also logs admin reads. `group_list_viewed` means an admin viewed the list of RBAC groups, and `group_member_list_viewed` means an admin viewed the members of an RBAC group.